Priya administers the Postgres database for an online shop. A colleague wants to let an AI agent answer questions from the orders table, and she asks what stops it from deleting rows or dropping a table.

The colleague's agent is built with the Claude Agent SDK and reaches Postgres through DBHub, a Model Context Protocol (MCP) server that gives the agent a tool named `execute_sql`. Unless that tool is restricted, it runs whatever SQL the agent emits, and that includes writes. The restriction belongs in DBHub's configuration file:

```toml
[[tools]]
name = "execute_sql"
source = "production"
readonly = true
```

Here `production` is the `id` of the database defined in the same file. With `readonly = true`, DBHub rejects `INSERT`, `UPDATE`, `DELETE` and DDL (schema-changing) statements. The agent then cannot modify Priya's data even if it emits a write.